**Q: A colleague mentioned a California firm that dug out of a big backlog using EvenUp. What's the story there?**

That firm handled 1,500+ active cases, with 250 in litigation at any given time, and ran all of its demand writing through one person. The result was a 45-day backlog, which it cleared after adopting EvenUp's Claude-based platform for personal injury firms. Demands that had taken a month came to take about ten minutes, and attorney review moved 75% faster. After filing suit, the firm also used EvenUp's drafting product, AI Drafts, to sharpen arguments into mediation briefs, which helped settle a traumatic brain injury case well into six figures. In one early slip-and-fall case, the first offer came back 10x higher than expected.